**Review notes on a security plan for a self-hosted Claude Managed Agents deployment**

*Plan under review:* a team is deploying agents that work with code, credentials, and internal systems. An engineer will read every session history to look for misuse, and credentials will be pasted into agent prompts.

**Comment 1: replace the manual reading.** Agents with this kind of access are a good fit for risk detection, the feature in which Claude reviews sessions for risky behavior. It can show when an agent misuses its access, so nobody has to go through each history. It also fits if the team wants to know how to fix a risk, or wants to stop an agent that repeatedly takes risky actions.

**Comment 2: move the credentials.** Credential vaults keep credentials out of both the agent's prompt and its sandbox. Use them in place of pasting secrets into prompts.

**Comment 3: add controls on tool calls and network reach.** Permission policies rule on every tool call before it runs. The egress gateway restricts the hosts that sandboxes are able to reach. These two controls and credential vaults all work alongside risk detection.

**Comment 4: record what a check transmits.** The plan should state that session history goes to the inference provider. For each session reviewed, a risk detection check sends the session's content, and a credential that appears in a tool result is sent with it.